Re-signed AWS requests leaving Claude Code's sandbox carry the real session token as `x-amz-security-token`, provided the credential pair names a token variable in `sessionTokenVar`. As for which hosts qualify for re-signing, the sandbox proxy looks at the masked entry for the access key ID and uses its `injectHosts` list. Both behaviors apply to credentials grouped with the user-or-managed setting `sandbox.credentials.awsPairs`.